# Decision guide: reauthorize, retry or do nothing after an MCP credential check

The Claude API's beta `mcp_oauth_validate` endpoint (`POST /v1/vaults/{vault_id}/credentials/{credential_id}/mcp_oauth_validate`, part of Managed Agents) tests a vault's MCP OAuth credential against its MCP server. The top-level `status` in the response is the overall verdict, and it points to the next action.

| Verdict | Meaning | Next action |
|---|---|---|
| `"valid"` | The credential authenticated successfully against its MCP server. | No repair is needed. |
| `"invalid"` | The probe reached the server and the server rejected the credential, or no access token is stored. Any refresh that was tried didn't recover it. | Usually the end user must authorize again. |
| `"unknown"` | The probe couldn't determine whether the credential works. | Validate the credential again. |

An `"unknown"` verdict is not a rejection. A network error can cause it, and so can a refresh that succeeded while the new access token went untested.

The response has a second field called `status`, nested in the `refresh` object. It reports only the outcome of the refresh-token exchange, in which a stored refresh token is traded at the token endpoint for a new access token:

- `"succeeded"`: the token endpoint issued a new access token.
- `"failed"`: the token endpoint answered with an error response.
- `"connect_error"`: a DNS, TLS or connection error kept the token endpoint from being reached.
- `"no_refresh_token"`: the credential has no refresh token stored, so no exchange took place.

Choose the action from the top-level verdict and use `refresh.status` to explain it. For instance, `refresh.status` of `"succeeded"` next to a verdict of `"unknown"` calls for a second validation, because the fresh token hasn't been tried against the MCP server.